**`debug_stderr` and `stderr` (Python Agent SDK)**

`debug_stderr` is a deprecated field of `ClaudeAgentOptions` in the Claude Agent SDK for Python, and the SDK ignores whatever value it holds. The option to use instead is `stderr`, a callback typed `Callable[[str], None] | None` with the default `None`. It receives the stderr output of the Claude Code CLI.

```python
from claude_agent_sdk import ClaudeAgentOptions


def on_stderr(text: str) -> None:
    print(text)


options = ClaudeAgentOptions(stderr=on_stderr)
```